**Whether a transcript shows that a tool call ran**

Seeing an `allow` answer or a result in a remote session transcript from the Compliance API is not proof that the tool call was executed, and the set of calls and approvals returned may have gaps. Withheld calls can be represented by an `assistant` entry whose `content_unavailable` is true. To find requests for permission and their answers in the output of Retrieve remote session messages, look for entries whose `role` is `control`.